**Design note: a pre-flight validator for an internal Claude API gateway**

*Goal.* Several teams send Messages traffic through one gateway. When the gateway sets `anthropic-version: 2026-10-21`, it should catch requests that the Claude API would refuse and return a clear explanation.

*Scope.* The validator runs on calls to `POST /v1/messages`, on token counting calls, and on every request inside a Message Batch created with `2026-10-21`, because the rules cover all three.

*Reject, since the API answers with a 400 error:*

| Check | Advice returned to the caller |
| --- | --- |
| `document` block directly in an `assistant` message | Move it to a `user` message |
| `text` block with a non-empty `citations` array in a `user` message | Remove `citations` from the block |
| `temperature`, `top_p` or `top_k` present | Remove the parameter |

*Let through.* An over-strict validator would break multi-turn chats, where callers resend Claude's earlier replies. Citations on `text` blocks in `assistant` messages are valid. So is a document nested inside another block, for example in a web fetch tool result that Claude returned. The document check therefore looks only at top-level blocks of assistant messages.

*Rejected idea: translating `temperature`.* A proposal to map a lowered `temperature` onto some other option was dropped, because `2026-10-21` has no setting that replaces it.

*Decision.* A caller that relies on a non-default `temperature`, `top_p` or `top_k` chooses between two paths. It can stop sending the parameter, or it can ask the gateway to keep that request on `2023-06-01`. The gateway does not remove the parameter silently.